`environment_not_found` and `environment_archived` are Claude Tag API error codes (beta, Claude Enterprise only) about `settings.environment_id`. The first has status `404` and means that the setting names no environment or runner pool the organization can use there. Correct the setting, not the ID in the request path. The second has status `400` and means that the setting names an archived environment, so name an active one.